**A Slack thread with Claude stops after the channel gets shared**

If a Slack channel is shared with more workspaces while Claude already has a session going in one of its threads, that session can't carry on. It began under a single workspace's configuration and remains tied to it. Starting a fresh thread with an @-mention of Claude is the remedy, since a new thread picks up the sharing the channel has now. Claude Tag signals this case in the old thread with "This channel is now shared across multiple workspaces, so this thread's earlier session can't continue here. Please @-mention me in a new thread."